On Olu's project board, new cards from the agent show a title but sometimes no detail text. His customers run different versions of his app, and only the older installs have blank cards.

The cards come from the `TaskCreate` tool in the TypeScript Agent SDK. Its output is a `task` object with the assigned `id` and the `subject`. The `description` that Claude Code saved is included on Claude Code v2.1.317 or later. The reliable approach is to read `task.description` and, when that field is absent, fall back to the streamed `tool_use` input:

```typescript
function detail(out: TaskCreateOutput, fromToolUseInput?: string) {
  return out.task.description ?? fromToolUseInput;
}
```

In Claude Code v2.1.268 and later (SDK v0.3.268 onward), `TaskCreate` is available by default only on Claude Opus 4.7, Claude Sonnet 4.6, Claude Haiku 4.5 and earlier models, and other models require opting in.